**Where does the encryption key live?**

*Q: Hello! We already run our encryption keys out of Azure Key Vault, and I'd love for our Claude Platform data to be encrypted with one of them too. Is there a feature for that, and does the key stay with us?*

Yes to both. The feature is called a customer-managed key, or CMEK. Your organization holds the key in its own key management service, and Anthropic encrypts your data using that key. Azure Key Vault is one of three supported services, alongside AWS KMS and Google Cloud KMS.

You create the key, register it with Anthropic, and attach it in the Claude Console to each workspace that uses it. Your organization needs CMEK access first, and attaching a key to a workspace is permanent.